Amara left a stdio MCP server connected in another browser tab, and she wants it stopped. Her usual method is to look up the process ID and kill it from a terminal.

The MCP Inspector web client can do this from its Active Sessions list, which shows every connection the backend holds and opens from the **Active sessions** button in the header. **Terminate** on a row closes that session's connection, which ends its stdio server process, and removes the row from the list. If a tab is still attached to the session, that tab is told the connection was terminated.

Two other controls help here. The refresh button re-reads the list. **New tab** opens another Inspector tab with its own session.